An SEO audit agent crawls a client's site page by page, and on Claude Sonnet 5.5 a short recap appears after each batch of checks. The developer wants those recaps to survive a move to Claude Opus 5.6.

They came from `thinking: {"type": "between_tools"}`. On Claude Sonnet 5.5 that type turns off up-front thinking and returns a summary in each progress update, meaning longer text between tool calls. Claude Opus 5.6 answers that type with a 400 error.

On Claude Opus 5.6, thinking is always on and `thinking` blocks are empty by default. Set the type to `"adaptive"` and choose a `display` value. `"updates"` returns a summary of each progress update while hiding reasoning; it is in beta and needs the `thinking-display-updates-2026-08-18` header. `"summarized"` mixes reasoning summaries in as well. A lower effort level reduces how much the model thinks.